# Code review: a Python status line script for Claude Code

A Claude Code status line script receives JSON session data on stdin, and Claude Code shows its output in a bar at the bottom of the interface. A teammate submitted this Python draft:

```python
data = json.load(sys.stdin)
model = data['model']['display_name']
directory = data['workspace']['current_dir']
cost = data['cost']['total_cost_usd']
duration_ms = data['cost']['total_duration_ms']
pct = data['context_window']['used_percentage']
print(f"[{model}] {directory} {pct}% ${cost} {duration_ms}")
```

**Missing or null values.** Parsing with `json.load(sys.stdin)` is right, but direct indexing breaks on an absent key. Use `data.get('cost', {}).get('total_cost_usd', 0) or 0`, and the same pattern for `total_duration_ms`. The trailing `or 0` covers null.

**Units.** `total_duration_ms` counts milliseconds. Integer-divide by 1000 for seconds, then use `// 60` for minutes and `% 60` for the remainder.

**Directory.** `workspace.current_dir` should be reduced to its folder name with `os.path.basename`.

**Context usage.** A 10-character bar is easier to scan than a bare number. Truncate `context_window.used_percentage` to an integer, falling back to 0 if null, divide by 10 to count the filled `█` blocks, and pad with `░`. Anthropic's multi-line example colors the bar green under 70%, yellow from 70 to 89%, and red at 90% or more.

The revised version:

```python
#!/usr/bin/env python3
import json, sys, os

data = json.load(sys.stdin)
model = data['model']['display_name']
directory = os.path.basename(data['workspace']['current_dir'])
cost = data.get('cost', {}).get('total_cost_usd', 0) or 0
duration_ms = data.get('cost', {}).get('total_duration_ms', 0) or 0
pct = int(data.get('context_window', {}).get('used_percentage', 0) or 0)

duration_sec = duration_ms // 1000
mins, secs = duration_sec // 60, duration_sec % 60

GREEN, YELLOW, RED, RESET = '\033[32m', '\033[33m', '\033[31m', '\033[0m'
bar_color = RED if pct >= 90 else YELLOW if pct >= 70 else GREEN
filled = pct // 10
bar = '█' * filled + '░' * (10 - filled)

print(f"[{model}] 💰 ${cost:.2f} | ⏱️ {mins}m {secs}s")
print(f"📁 {directory} {bar_color}{bar}{RESET} {pct}%")
```

The `:.2f` format specifier shows the estimated cost with two decimal places.